Sam, a senior developer at a nonprofit, prefers to handle review comments himself and asks his administrator, Ines, to keep Claude from committing to his pull requests. Everyone else wants the help to continue.

Ines manages PR Steward, which pushes commits for review feedback, on the **Claude Ship** page. It can be turned off at three levels:

- The organization: click the **Steward** switch.
- One repository: click **Edit** beside it and set **Steward** to **Off**.
- One author: add their GitHub username to **Excluded users**.

The third fits Sam. Turning PR Steward off stops it from starting on more pull requests, but it keeps working for a time on those that already have the `claude-pr-steward-watching` label. For one author, that can be about a week. To stop it there too, Ines removes the label from Sam's pull requests first.